According to the change history, a new login for a ticketing system was added this morning. According to the concert promoter's setup script, the same call ended in `503`. The developer has to decide which one to believe.

The login is a credential in a Claude Tag Bundle, the set of instructions, repositories, plugins, credentials and domain entries attached to Slack channels or workspaces. When a request to change a Bundle's credentials or domain entries returns `503`, the Activity Feed can record events even if nothing was stored. An event such as `ccr_agent_proxy_credential_created` is then no proof that the credential exists.

The developer settles it by reading the Bundle's credential list with the Claude Tag API (beta, Claude Enterprise organizations only). For a domain change, the Bundle's domain entries show what was stored.